Tasks that every model passes get retired, and each new product capability gets tasks that prove it. This upkeep treats an eval "as a product, not a one-time report," in the words of Alex Wang, who works in Applied AI. Wang's company is Rogo, the AI platform for financial firms, and the practice appears in Anthropic's article "How to evaluate new models: four best practices from six teams."